The installer of the Legal Builder Hub plugin, in Anthropic's `claude-for-legal` repository, is designed so that nothing is written to disk without a fresh typed `yes` from the user. Approval is not inferred from earlier messages. As defense in depth, the installer also recommends running the fetch and analysis of a community skill in a read-only subagent, so that Write capabilities become available only once approval has been given.